Priya builds a research tool on Claude Managed Agents. One of her sessions has been working for a while, and she wants to see every line of work inside it. So far she has only the session's ID saved in her database.

The beta List Session Threads endpoint of the Claude API gives her this view. It is a `GET` request to `/v1/sessions/{session_id}/threads`, and it returns the threads that belong to that one session. The only path parameter is `session_id`, a string, so the stored ID is enough to make the call:

```bash
curl https://api.anthropic.com/v1/sessions/$SESSION_ID/threads \
    -H 'anthropic-version: 2026-10-21' \
    -H 'anthropic-beta: managed-agents-2026-04-01' \
    -H "Authorization: Bearer $ANTHROPIC_API_KEY"
```

The response holds the threads in a `data` array, along with a `next_page` cursor for further results.